A data pipeline at an online furniture retailer "tidies" records of Anthropic's access before archiving them: it strips profile IDs from some and fills them in on others. Later, the tidied copies fail their integrity check.

That is the designed behavior of the Access Transparency transparency log (beta), the signed, append-only log available through the Compliance API. Each event is committed as a leaf, and leaf version `0x02` has an optional field, `user_profile_id`. Removing an optional field from a served event, adding one, or changing its value makes the event fail verification. The failure occurs on any verifier that rebuilds a leaf version containing that field, and it occurs whichever leaf the log actually holds. The developer should run verification on the event exactly as `GET /v1/compliance/activities` served it and keep any edited copy separate.